Cancelling a florist's standing order means that no roses arrive on Friday. A flower wholesaler's PHP backend currently carries out every cancellation that its agent requests, and the developer wants each request examined first.

Claude Managed Agents (beta, header `managed-agents-2026-04-01`) can have the server check each call to a custom tool, an operation that your application defines and executes. Set the tool's `permission_policy` to `{"type": "auto"}`:

```json
{
  "type": "custom",
  "name": "order_cancel",
  "description": "Cancel a standing order",
  "input_schema": {
    "type": "object",
    "properties": {
      "order_id": {"type": "string", "description": "Order ID"}
    },
    "required": ["order_id"]
  },
  "permission_policy": {"type": "auto"}
}
```

The PHP and Java SDKs name the field `permissionPolicy`, and C# and Go name it `PermissionPolicy`. The setting needs a matching change in the backend: since Claude doesn't run custom tools itself, the wholesaler's code has to run only the calls that are allowed.